The `subscribe` message in the Zoom plugin's RTMS quick-overview code is sent as soon as the WebSocket opens, and it requests the `audio`, `transcript` and `chat` media types. After that, the client parses every incoming message as JSON and switches on `message.type`, with cases for `audio`, `transcript`, `chat`, `participant_joined` and `participant_left`. The code belongs to the guide "Retrieve Meeting Details and Subscribe to Events".

```javascript
ws.on('open', () => {
  ws.send(JSON.stringify({
    type: 'subscribe',
    mediaTypes: ['audio', 'transcript', 'chat']
  }));
});
```